**Decision guide: summarize everything, or keep recent turns?**

On-demand compaction on Claude Platform lets an application request a summary of a conversation and continue from it. The ordinary loop summarizes the whole history. Keep-tail compaction summarizes only the older part and sends the newest turns after the summary in their original words. Four questions help in choosing and sizing it.

**Does Claude need the exact text of the latest exchanges?** If so, use keep-tail compaction. A recipe app assistant that has just listed the fields of a `Recipe` table, and is about to be asked which of them are required, can keep that list in front of Claude verbatim.

**How much room must the compaction free?** Each kept turn returns at its full length. A short tail leaves more room for the conversation to grow, and a long tail reduces what the compaction gains. Keep the number of turns the task needs verbatim.

**Can the application manage the split itself?** It has to, because the API has no parameter for choosing kept turns. The code picks a cut point in its own history. Messages before that point go into the request that has `"compaction": {"type": "summarize"}`, and messages from that point onward are retained.

**Is the feature offered where the application runs?** Keep-tail compaction is in beta, with the header `compact-2026-09-04`, on select models such as Claude Opus 5.6 on the Claude API. The platforms are the Claude API, Amazon Bedrock, Amazon Bedrock (bedrock-runtime), Claude Platform on AWS, Claude Models on Google Cloud (Google managed) and Microsoft Foundry. Applications on `bedrock-runtime` reach it through the InvokeModel API and put the beta in the request body.